**Q: How much data can Triple Whale's agents handle, and how long can they run on their own?**

A: Anthropic's case study on Triple Whale, an ecommerce company whose AI agents run on Claude, gives two figures. On volume, the agents process up to 150,000 tokens of complex financial and marketing data, tokens being the units in which a language model's input is counted. On autonomy, they plan and execute up to 1,000 different analytical steps by themselves. The case study measures that autonomy in steps rather than in time. Both numbers are upper limits rather than typical values, and they describe agents for which Triple Whale had chosen Claude 3.7 Sonnet as the default model.